Before a Monday meeting, an operations lead at a hedge fund is asked to write down exactly what a research plugin for Claude contains, so that the investment team can decide whether to try it. She needs the full inventory, with each name spelled correctly.

The plugin is Pinegap, an AI-powered equity research platform listed in the Claude marketplace. Its listing shows 18 tools: company-profile, competitive-landscape, earnings-price-reactions, executive-bios, health, latest-period, management-compensation-drivers, market-quote, podcast, primer, proxy-review, proxy-voting, red-flag-governance, stock-lookup, value-chain, watchlist-create, watchlist-list and watchlist-update. She copies them in that alphabetical order, in lowercase with hyphens, as they appear at claude.com/marketplace/plugins/pinegap. For context, her note adds the listing's claim that Pinegap serves the day-to-day fundamental research of buy-side equity analysts and portfolio managers.